# Sequence: A Vendor Question from Intake to Saved Template

Anthropic's Legal Productivity Plugin handles vendor legal questions through its `/legal-response` skill, invoked with the inquiry type `vendor` or `vendor-question`. The workflow has six steps.

**Steps 1 to 3.** Claude identifies the inquiry type, looks for a template in local settings such as `legal.local.md`, and checks escalation triggers. A dispute, a potential breach or a vendor threatening litigation or termination is among the triggers that stop a templated response.

**Step 4, Gather Specific Details.** Claude is told to prompt the user for four items: the vendor's name, the reference agreement if one applies, the specific question being addressed and the relevant contract provisions.

**Step 5, Generate Response.** The gathered details go into the template. The skill asks for a professional and clear tone that is not overly legalistic for business audiences, and for all the legal elements that this type of response requires. Specific dates, deadlines and obligations should be referenced, the recipient should be given clear next steps, and appropriate disclaimers or caveats should be included. Claude then presents the draft to the user for review before sending.

**Step 6, Template Creation.** This step applies when no template exists and the user wants to create one. Claude is instructed to go through the skill's Template Creation Guide and to show the finished template for review. It should then suggest that the user save the approved template to their local settings so that it is available in future.

The skill assists with legal workflows and does not provide legal advice. It says that generated responses should be reviewed by qualified legal professionals before being sent, especially for regulated communications.